Not every maintenance step for a Claude Enterprise MCP tunnel has a version written for Argo CD, Kustomize, or plain `kubectl apply`. Where your tool has none, use the Helm version. Check the name before you paste a command: an install that was given a different install name needs that name substituted throughout, because unless a step states something else, Helm commands are written for `values.yaml` and the name `mcp-tunnel`.